Lucia leads development at a small museum and has been told to plan a month-long trial of Claude for her fundraisers. She has never designed a pilot, and her planning document is still empty.

She can hand the first draft to Claude. The Claude for nonprofits admin guide suggests using Claude itself to facilitate planning during Activation, the rollout phase for first users and early wins. It offers this example prompt:

```
Help me design a 30-day pilot plan for introducing Claude to our fundraising team. Include milestones, success metrics, and potential challenges.
```

The prompt states a duration, names the team, and asks for three components: milestones, success metrics and potential challenges. Because Lucia's group is a fundraising team, she can enter the wording into Claude as written.